FDA-Clinical-Protocol-Template.md is an NIH/FDA clinical trial protocol template included with the clinical-trial-protocol skill in Anthropic's anthropics/healthcare GitHub repository. Its Section 8.3.5, Adverse Event Reporting, and Section 8.3.6, Serious Adverse Event Reporting, address what investigators are responsible for reporting. Both caution that sponsors have additional responsibilities under regulations. The template does not describe those sponsor duties and says they should be incorporated into relevant standard operating procedures (SOPs).